Ruslan is on call for a company that runs Claude Code sessions on its own machines. He had written a log alert that matched the exact wording of the error shown when a setting committed to a repository is refused. After an upgrade the alert went silent, although developers still reported refusals.

The wording had changed. In Claude Code 2.1.354 (December 21, 2026), the self-hosted runner's error for a refused repository setting was changed to name the file and the entry. Alerts that match the old text need updating.

Ruslan replaces his pattern with this string:

```text
[runner:session] repo-committed
```

When the alert fires, the error tells him which file and which entry were refused, so he can pass those details to the repository's owner.